A build engineer has a validation script that gives the same answer for the same input and has to finish quickly. He wants his Claude Code plugin to run that script as it is, with no model judgment involved.

A command hook fits. In the plugin-dev hook-development skill, command hooks execute bash commands for deterministic checks, and the skill writes one like this:

```json
{
  "type": "command",
  "command": "bash ${CLAUDE_PLUGIN_ROOT}/scripts/validate.sh",
  "timeout": 60
}
```

The skill recommends prompt-based hooks in general, but it names four jobs for command hooks: fast deterministic validations, file system operations, external tool integrations and performance-critical checks. The engineer's script is both deterministic and speed-sensitive, so he puts its path in the `command` field.